**Q: Is Homebrew the only way to get Anthropic's `ant` command? Half our team isn't on Macs.**

The `ant` CLI, which includes a prebuilt worker for Claude Managed Agents self-hosted sandboxes (beta), installs three ways:

```bash
# Script: macOS, Linux, WSL
curl -fsSL https://platform.claude.com/install/ant.sh | sh

# Homebrew: macOS
brew install anthropics/tap/ant

# Source: Go 1.26.11 or later
go install github.com/anthropics/anthropic-cli/v2/cmd/ant@latest
export PATH="$PATH:$(go env GOPATH)/bin"
```

The `export` line is needed only if Go's binary directory isn't already on your `PATH`. Run `ant --version` to confirm the installation. Teammates on Windows can use the curl command inside Windows Subsystem for Linux (WSL). Anyone who signs in with the CLI inside WSL should run their code there too, so that it finds the sign-in.